The year-end 1099 example in the tax-season-organizer skill, part of Anthropic's Small Business plugin, keeps payees with corporate-sounding names on the list as Form 1099-NEC candidates. Spark Digital Inc. (USD 6,000) carries the note that "Inc." makes it likely corp-exempt, and Apex Web Solutions (USD 15,200) carries the note that "Solutions" means it may be a corp. In both sample cases the corporation exemption is not assumed; the business's accountant is asked to confirm it.